A 400 error after replacing the tools of a Claude Managed Agents session on Amazon Bedrock can come from a `configs` entry that names an unsupported tool. When building the `agent.tools` array for the beta Update Session request (`POST /anthropic/v1/sessions/{session_id}`), keep two names out of `configs`, since Amazon Bedrock supports neither and naming just one makes the request fail. Those two tools are `web_search` and `web_fetch`.